**I saved `TOKEN=$(ant auth print-credentials)` and echoed it. Why is it a whole JSON document?**

That is what the command prints by default. In the Anthropic CLI (`ant`), `ant auth print-credentials` with no flag outputs the entire credentials JSON. The bare OAuth access token comes out only when you add `--access-token`:

```sh
TOKEN=$(ant auth print-credentials --access-token)
```

Use that flag every time the value is headed for an `Authorization` header on a Claude API request. If the JSON ends up after `Bearer` instead, the failure doesn't point at the cause: the call yields an empty response or an HTTP/2 protocol error. When you see either symptom in a script that authenticates with an `ant` login, check for the missing flag.